Ravi looks after a mixed fleet of Macs and Windows PCs at a publishing house. He started writing a device profile by hand to point Claude at the company's Azure-deployed models and would rather have the file generated for him.

Claude Desktop on 3P has an in-app configuration window that exports the file for Microsoft Foundry:

1. On an evaluation device, open **Developer > Configure Third-Party Inference…**.
2. In the **Connection** section, set **Inference provider** to **Foundry**.
3. Fill in the connection fields in the **Foundry credentials** card.
4. Under **Models**, add at least one **Model list** entry, using the Microsoft Foundry deployment name recorded when the model was deployed.
5. Click **Export**, which produces a `.mobileconfig` file for macOS or a `.reg` file for Windows.

Ravi then deploys the exported file with MDM, his device management system.